A language-learning company sends everything through one Claude Console organization: the tutoring chat that students use and the coding help that its engineers use. Enrolling in Enterprise Frontier Safeguards (EFS), a beta offering on Claude Platform, the admin meets a usage question in the Verification Portal and both answers seem true.

For an organization with mixed traffic, the right selection is **Customer use**, the category for products used by people outside the business. The portal can then provide a separate **Internal use** organization for team-only work, either by creating a new one or by linking an existing one. Both routes link the two organizations, and the link is irreversible, so the admin should choose carefully. The last step is moving the engineers' coding traffic to the **Internal use** organization.